write-openapi is a skill in the GitBook plugin for Claude, aimed at OpenAPI/Swagger API reference documentation in GitBook. It authors, configures, structures and troubleshoots that documentation. The skill is meant for tasks involving a GitBook OpenAPI block, which is also written as the `{% openapi %}` block.